A logistics marketplace routes incoming freight inquiries with Claude Haiku 5.5 (`claude-haiku-5-5`), a model for high-volume, latency-sensitive tasks such as classification, extraction and routing. For tangled cases, a developer hand-wrote a second call to Claude Sonnet 4.6 and pastes its opinion back in.

The advisor tool (beta on the Claude API) replaces that workaround by letting the executor, here Haiku 5.5, consult an advisor model server-side mid-generation. Sonnet 4.6 can't take that role, and neither can Claude Opus 4.6.

Haiku 5.5 and Claude Sonnet 5 (`claude-sonnet-5`) executors share 15 valid advisors: Claude Mythos 5.2, 5.1 and 5; Claude Fable 5.2, 5.1 and 5; Claude Opus 5.6, 5.5, 5, 4.8 and 4.7; Claude Sonnet 5.6, 5.5 and 5; and Haiku 5.5. In Python, with Sonnet 5.6 advising:

```python
tools = [
    {
        "type": "advisor_20260301",
        "name": "advisor",
        "model": "claude-sonnet-5-6",
    }
]
```